# Schema proposal: storing local session messages in a database

**Goal.** Persist transcripts fetched from the Compliance API's local session messages endpoint, which serves Claude Enterprise organizations and covers sessions on users' machines (Cowork, Claude Code, Claude Science and others; some coverage is in beta).

**Table `messages`**

- `id`: primary key. The API keeps a message `id` stable while the turn is retained.
- `position`: our own counter, assigned in returned order. We sort on this and never on `created_at`, because every message rebuilt from one inference call carries that call's timestamp and adjacent rows often tie.
- `role`: `user` or `assistant`.
- `model`: nullable. It holds the serving model for assistant turns captured from the Claude API, and is `null` for user messages and for assistant messages with `provenance` set.
- `provenance_type`: nullable free text. `null` means verified, captured content, the usual case. Known values are `content_unavailable`, `client_asserted` and `synthetic_marker`. We reject a strict enum because clients must tolerate unrecognized types and reasons.
- `provenance_reason`: filled for `content_unavailable` with `not_captured`, `client_aborted`, `cmek_key_revoked`, `retention_elapsed` or `oversize`.

**Table `blocks`** (zero or more rows per message)

| Block | Columns |
| --- | --- |
| `text` | `text`, `truncated` |
| `tool_use` | `id`, `name`, `input`, `truncated` |
| `tool_result` | `tool_use_id`, `name`, `is_error`, `content` (array of `text` entries), `truncated` |

`input` is stored as a string, since the API delivers it JSON-encoded rather than as an object. Three shapes suffice: MCP tool traffic and most server tool traffic arrive normalized as `tool_use` and `tool_result`, and other block types arrive as `[<block type> content not shown]` placeholders.

**Rule.** Rows with provenance are never dropped. A `content_unavailable` message has an empty `content` array and so no block rows, but it is present and unavailable, not missing. Marker and client-asserted messages begin with a bracketed explanatory `text` block flagged `truncated: true`.